**Questions and answers: working with the Zoom Meeting SDK Electron wrapper**

*Where does this description come from?*
The partner-built Zoom plugin for Claude, kept in Anthropic's knowledge-work-plugins GitHub repository, contains an architecture guide for the Zoom Meeting SDK on Electron. The answers below report what that guide says.

*What model does the wrapper follow?*
According to the guide, it is a service + controller + event callback model. Code reaches functionality through a service or a controller, and results come back through callbacks registered for events.

*Is there a standard order of operations?*
There is, and the guide labels it the "universal pattern". It has four steps. The app first gets the service or controller, then registers one or more event callbacks, then invokes the async action, and finally handles the callback result or error codes.

*How do the steps relate to the model?*
The opening step uses the service and controller parts of the model. The second and fourth steps use the event callback part, once to register the callback and once to process what it delivers. Between them sits the asynchronous call itself.

*When are callbacks registered?*
The pattern places registration second, ahead of the action that the callbacks report on.

*Which parts of the wrapper are described as optional?*
The guide groups five items as optional modules: raw data, webinar, AI companion, whiteboard and QA/polling. It lists them together as one of the wrapper's layers.